Consider a Claude chatbot whose owner has logs and an issue tracker but does not want the logs used for testing. The eval inputs then come from the tracker, since complaints are the next most faithful source after production traffic. Had there been no tracker either, hand-written examples would be next, with synthesis from the codebase as the lowest-fidelity fallback. This take-the-first-acceptable-source procedure is how `/claude-api build-eval` selects inputs for an eval.